**Plan availability of computer use in the Claude Code CLI**

Computer use lets Claude open apps, click, type, and view the screen from the Claude Code CLI on macOS 14 or later, in an interactive session. It is available for Pro, Max, and Ultra plans. For Team and Enterprise plans it is in public beta and carries two extra conditions: Claude Code must be v2.1.336 or later, and an Owner must turn on computer use for the organization.